`agentid` is a component of AgentMail, a plugin in the Claude marketplace that gives an agent its own email address. The component creates accounts for an agent at third-party services with AgentID, and an AgentMail inbox serves as the agent's identity for those accounts. It also shows where each inbox already has an account.